Turning downloaded audio into a transcript takes two statements in the Claude Cookbook's April 10, 2024 Python notebook that feeds Deepgram output to Claude. One selects Deepgram's `nova-2` model and enables `smart_format`. The other submits the audio payload with those settings through the `deepgram` client, where `payload` contains the recording's bytes.

```python
options = PrerecordedOptions(model="nova-2", smart_format=True)
response = deepgram.listen.prerecorded.v("1").transcribe_file(payload, options)
```

The settings object is `PrerecordedOptions`, and the method that performs the transcription is `transcribe_file`, reached through `deepgram.listen.prerecorded.v("1")`.